A session that was working in a git worktree (an isolated checkout with its own branch) doesn't always get back into it. When you resume such a session interactively and Claude Code can't return it there, Claude Code tells you so, and the opening words identify the case. A removed directory gives `Your worktree <path> no longer exists`. A failed check gives `Could not verify your worktree <path> this time`. An unsafe worktree gives `Did not re-enter your worktree <path>`, and a launch location from which Claude Code can't vouch for the worktree gives `Could not re-enter your worktree <path>`.